**SEP-1613's three options for the MCP spec's draft-07 schema**

SEP-1613, the Model Context Protocol (MCP) proposal created 2025-10-06, listed three ways to deal with the specification's own schema, which referenced JSON Schema `draft-07`:

1. Update the schema generation script to patch the output to 2020-12 after generation, which the proposal's PR did.
2. Switch to a different schema generator that supports 2020-12.
3. Leave the schema as is, posed as a question since it might not actually conflict with the spec.

The author preferred option 1 in the short term and option 2 as a follow-up.